**The "even when you feel confident" search instruction for Claude Sonnet 5.5**

This instruction goes in the system prompt of a product that gives Claude Sonnet 5.5 a search tool, to counter the model's occasional habit of answering from training knowledge:

```text
Use the search tool to check specifics that may have changed since your training, such as what is allowed, required, or charged, even when you feel confident. For researched work such as a report or a comparison, gather current sources rather than writing from your training knowledge.
```

Its first sentence covers individual details that go stale. Its second covers longer researched output.